Long-time Java dev, slightly puzzled. I wrote `import com.anthropic.models.beta.*;` thinking that covers everything beta in the Claude SDK, yet `BetaMessage` stays unresolved. Isn't all the beta material in that one package?

**Reply:** It's split in two. The Claude API Java SDK has two beta-related import prefixes with different jobs. `com.anthropic.models.beta` contains `AnthropicBeta`, the class of beta-flag constants. `com.anthropic.models.beta.messages` contains the types for the beta messages endpoint, the one you reach with `client.beta().messages()`. `BetaMessage`, `BetaStopReason` and the beta `MessageCreateParams` are all in that second package.

```java
import com.anthropic.models.beta.AnthropicBeta;
import com.anthropic.models.beta.messages.BetaMessage;
```

Your wildcard picks up `AnthropicBeta` only from this pair, because a Java wildcard import stops at its own package level.